**Update External Key (Claude API, beta)**

Update External Key is the beta endpoint of the Claude API that partially updates an external key config. Fields omitted from the request are left unchanged, so the request does not have to restate the whole config.

```
POST /v1/organizations/external_keys/{external_key_id}
```

The method is `POST`, and `{external_key_id}` is the ID of the config being updated. Get External Key and Delete External Key use the same path with `GET` and `DELETE`.